Picture a Claude Platform workspace that serves Claude API requests normally at noon and rejects them by one o'clock. A revoked or disabled encryption key can produce that pattern: once the key has taken effect, successful requests can continue for as long as an hour after the change, and then they fail. The key involved is the customer-managed key, also relevant to the beta Enterprise Frontier Safeguards (EFS). Attaching it in the first place can't be undone and switches some features off.